AWS Ops Agent is one of the two agents behind the AWS Agents for DevSecOps plugin for Claude Code; the other is AWS Security Agent. Within the plugin, AWS Ops Agent performs release readiness review of code changes and automated release testing of web and API based applications. It also handles operational incident response and topology exploration.